**Our model-graded eval for a Claude app would cost roughly double what the team can spend. Which knobs lower the bill?**

There are three. First, move the judge, the model that grades each output, to a cheaper model. Second, cache more aggressively. Third, cut the input set down to the discriminating cases, meaning those whose scores help tell one variant of the app from another. The pilot, a small trial run on a handful of inputs, shows which cases carry that signal: rank them and keep the top K. If you trim, the improvement rounds run on those K cases, and the full set still runs once on the baseline and once on the winner. Any change to the case count calls for presenting the estimate again.